**Is there a Claude plugin for looking up state tax figures that shows where each number came from?**

Yes. AdvisorWorld Reference Data is a plugin listed in the Claude marketplace at claude.com/marketplace/plugins, under the tagline "Compare sourced U.S. state tax reference data." It is for looking up and comparing reference data on three kinds of U.S. state tax: income, estate, and inheritance. According to its listing, the data comes with field-level citations, meaning that sources are attached to individual data fields, and with verification receipts. The coverage that the listing describes is U.S. state taxes, and it presents the results as reference information, not tax or legal advice.